**Q: My price series for the company and its peers might not all begin on the same day. Which start date does the S&P Global earnings preview skill use for stock returns?**

It uses one shared date. For the year-to-date (YTD), 1-year, 30-day and 90-day stock returns, the `earnings-preview-single` skill tells Claude to find the common first date across all tickers in `prices.csv` and compute returns from that date. The skill belongs to the S&P Global plugin in Anthropic's financial-services repository, and its sample `calculations.csv` rows show two tickers with the same base date:

```
D,yoy_return,+17.6%,(end-start)/start,"end=65.46,start=55.67,base_date=2025-02-19"
DUK,yoy_return,+13.0%,(end-start)/start,"end=126.32,start=111.79,base_date=2025-02-19"
```